**Q: Adding a marketplace in Claude Code gave me `HTTPS authentication failed`. Should I start by regenerating my token?**

Check the repository first. When adding or updating a marketplace from a git repository fails with `Failed to clone marketplace repository:` followed by `SSH authentication failed` or `HTTPS authentication failed`, credentials are only one possible cause. A misspelled `owner/repo`, a repository that doesn't exist, or a private repository you can't see all end in the same message.

Open the repository URL in your browser, or run this in your terminal, to confirm that it exists and that you have access:

```shell
git ls-remote <url>
```

If the repository turns out to be right, the cause is credentials, and only those git can get without a prompt or askpass program will succeed.